If a file-by-file plugin upload to a Claude Enterprise organization fails to find the manifest, check the file names on the multipart parts. A part called just `plugin.json` is missed, because the Plugins API reads each part's name as the path inside the plugin and the manifest belongs at `.claude-plugin/plugin.json`. When your tooling gives no way to set paths, send a single archive in the `files[]` field of `POST /v1/organizations/plugins`.